# Scripting pattern: reading error codes from Claude Tag credential updates

A shell script that edits Claude Tag Bundle credentials calls the Claude API's beta endpoint `POST /v1/organizations/claude_tag/bundles/{bundle_id}/credentials/{credential_id}`. It can validate its inputs cheaply, since Bundle IDs start with `capp_` and credential IDs with `apc_`. On failure it can report the HTTP status together with the value of `error.details.error_code`.

```bash
[[ $BUNDLE_ID == capp_* && $CREDENTIAL_ID == apc_* ]] || exit 1

status=$(curl -s -o resp.json -w '%{http_code}' \
    https://api.anthropic.com/v1/organizations/claude_tag/bundles/$BUNDLE_ID/credentials/$CREDENTIAL_ID \
    -H 'Content-Type: application/json' \
    -H 'anthropic-version: 2026-10-21' \
    -H 'anthropic-beta: experimental-claude-tag-2026-10-21' \
    -H "Authorization: Bearer $ANTHROPIC_API_KEY" \
    -d @update.json)

[ "$status" = 200 ] || echo "$status $(jq -r '.error.details.error_code' resp.json)"
```

After a success the credential has the same identifier, so stored references to it remain valid.

Three conflict codes arrive with status 409: `credential_already_exists`, `credential_host_in_use` and `slack_channel_set_up_settings_conflict`.

Five codes arrive with status 403: `api_key_scope_missing`, `organization_level_scoped_api_key_required`, `claude_tag_writes_not_enabled`, `remote_sessions_not_enabled` and `compliance_configuration_restricted`.

Nine codes arrive with status 400. Grouped by prefix, they are:

| Prefix | Codes |
|---|---|
| `bundle_` | `bundle_attachment_not_supported`, `bundle_on_call` |
| `cmek_` | `cmek_not_ruled_out`, `cmek_operation_unsupported` |
| `credential_` | `credential_auth_required`, `credential_host_not_allowed`, `credential_host_restricted`, `credential_limit_exceeded`, `credential_read_only` |

The prefix does not determine the status: `credential_host_restricted` is a 400, while `credential_host_in_use` is a 409. A script that branches on these codes also needs a fallback branch, because the endpoint can return the Claude API's general HTTP errors as well.